`bootstrapUrl`, the Claude Desktop key for bootstrap remote configuration, behaved differently from v20.24353.0 (2027-01-05) in one specific case. On a device that has this key and also sets its own inference connection, sessions now waited for the server once the server had named a different connection. Both conditions are needed: a device-level inference connection, and a server that has named another one.